To keep parallel tool calls working over a Claude API conversation, the message history has to meet two conditions. First, the answers to a turn's tool calls are sent together: three `tool_use` requests mean three answers in the very next user message, whichever way the application executed them. Second, no text content is placed ahead of those answers within the message. The blocks that carry the answers have the type `tool_result`.